A tea shop's label printer is getting a small Java feature that puts a short poem on each tin, with the words appearing on the counter display as they are written. The developer wants to know what the request has to look like.

In the Anthropic Java SDK, a streaming request is described with `MessageCreateParams`. The builder takes the model, a token limit for the reply and the user's message:

```java
MessageCreateParams params = MessageCreateParams.builder()
    .model("claude-opus-5-6")
    .maxTokens(64000L)
    .addUserMessage("Write a haiku")
    .build();

try (StreamResponse<RawMessageStreamEvent> streamResponse = client.messages().createStreaming(params)) {
    streamResponse.stream()
        .flatMap(event -> event.contentBlockDelta().stream())
        .flatMap(deltaEvent -> deltaEvent.delta().text().stream())
        .forEach(textDelta -> System.out.print(textDelta.text()));
}
```

The `L` suffix in `64000L` marks the value as a `long`, which is how `maxTokens` is given. Passing the built object to `client.messages().createStreaming(params)` is the step that streams the response from `claude-opus-5-6` as events.